Setup finally passes on the second attempt for a brewery's inventory assistant. The first run of its MCP tunnel setup in Claude Enterprise failed, the network team configured the HTTP forward proxy, and the developer ran setup again. It is tempting to call the job finished.

Three things remain. First, revoke any setup token right away: until it is revoked or expires, whoever holds it can add or revoke a certificate authority (CA) on the tunnel. An Owner does this under **Setup tokens** on the tunnel's page, and the tunnel's CAs get checked along with it.

Second, go back to the install or procedure that failed and complete it, then complete the rest of the repair that was being followed.

Third, run the tunnel client's `doctor` command to confirm that the client connects through the forward proxy, keeping any direct route to Anthropic open until that check passes.